Mei reviews translated code and assumes that anything written strictly by the team's rules must be safe. A colleague asks her what happens when the rules themselves allow a wrong answer.

Run 1 of the Claude Code Migration Kit (toml 0.10.2, Python to TypeScript, 2026-06-10) recorded such a case in its Step 2 bakeoff, where a rule-following translator and a native translator were compared. Of 14 material differences, 1 had both translators wrong. The rule-following translator silently emitted corrupted output where Python crashes:

```
"01xundefined"
```

That output was fully legal under the rulebook as it stood before amendment. According to the run notes, this bug class would have replicated across the whole fan-out, the stage where files are translated in parallel. The bakeoff exposed it first, and 10 amendments were applied at the gate.